**Proving to the callback that the caller is the agent server**

A bakery franchise built a small service that signs assertions, the statements that its self-hosted Claude Managed Agents server trades for gateway tokens under the `oauth_exchange` supplier. The ordering agent is moving to Kubernetes, and the service needs proof of who is calling it.

`assertion.auth` sets how the server authenticates to this callback. The choices are a client certificate, `type: mtls` with `cert_file` and `key_file`, or a bearer token read from a file, `type: bearer_file` with `token_file`.

The team picks a certificate. On Kubernetes, certificate files and any client secret go in a Secret whose name is set in the chart's `server.extensionFiles.secretName`. The settings then use paths under `/run/cma-server/extension-files/`:

```yaml
auth: { type: mtls, cert_file: /run/cma-server/extension-files/client.pem, key_file: /run/cma-server/extension-files/client.key }
```

If a client secret is used, `secret_file` points under the same directory.